**Inviting someone to an organization programmatically**

To bring a new person into an organization from a script, send a JSON body with their email address and intended role as a POST to `https://api.anthropic.com/v1/organizations/invites`. That route is the Claude API's Create Invite endpoint.

```json
{"email": "user@example.com", "role": "user"}
```

On plans whose members come from a finite pool of purchased seats, the invite takes a seat from the lowest tier that has one available, and no parameter selects the tier. If every seat is taken, the call fails with a 400 error and no seat is purchased.